**How can my code tell that Claude wants a tool run?**

*I assumed I'd have to scan Claude's reply text for something like "call get_weather". Is that how tool calls arrive in the Messages API?*

No text scanning is needed, because the call is structured. A Claude Messages API response that calls a tool has `stop_reason` set to `"tool_use"`, and its `content` array includes a block of type `tool_use`:

```json
{
  "type": "tool_use",
  "id": "toolu_01T1x1fJ34qAmk2tNTrN7Up6",
  "name": "get_weather",
  "input": { "city": "San Francisco" }
}
```

Three fields describe the call. `name` says which tool Claude picked, `input` holds the arguments, and `id` identifies this particular call. Keep the `id`, since the result you send back repeats it. The `tool_use` block may share `content` with a thinking block, so look for it by `type`.